**Longer cache lifetime sounds strictly better. Shouldn't the one-hour option always save me money in Claude Code?**

Only for certain work patterns. The one-hour time to live (TTL), which sets how long the prompt cache survives a pause, carries a higher rate for cache writes than the five-minute TTL. It pays off when you let a session sit idle and return later, since you avoid reprocessing a prefix (the cached start of the request) that would otherwise have expired. For short bursts where you never pause longer than five minutes, it costs more: you pay the higher write rate and never use the extra lifetime.